**StubHub and Claude: any cost savings?**

Yes. Anthropic's StubHub case study reports that the ticket marketplace decreased the costs of its customer service operations by over 30% with Claude. That figure applies to customer service operations specifically. The same case study says response quality improved while those costs came down, so the savings are presented as coming together with better answers for customers. StubHub uses Claude through the Claude Platform, and customer support is its primary use case.